**How to get a first answer from Windsor.ai for E-commerce**

These steps describe a first session with Windsor.ai for E-commerce, a plugin in the Claude marketplace.

1. **Add the plugin to Claude.** It comes with a connector called Windsor Ecommerce, and the address that connector uses is mcp.windsor.ai.

2. **Use the `ecommerce-get-started` skill for setup.** Its job is to set up the plugin and bring you to a first answer. It covers signing in to the Windsor.ai e-commerce MCP (Model Context Protocol) server. It also covers connecting or reconnecting platforms such as Shopify, Amazon Seller Central, WooCommerce, BigCommerce and Klaviyo.

3. **Ask Claude a question.** The plugin's listing says you can ask about sales, orders, average order value, top products and stock. It also names three platform-specific topics: Amazon sales by ASIN (Amazon's product identifier), Google Merchant Center product issues and Klaviyo revenue.

4. **Run a command for a ready-made report.** To see orders, revenue and average order value over time across your connected stores, together with the best-selling products, enter:

```
/store-sales
```

5. **Compare with the previous period.** The following command sets this period against the previous one for every connected store. It covers orders, revenue, average order value and units, and it shows what moved most.

```
/compare-store-periods
```